**Pins and versions saved in claude.ai**

A pin fixes an organization-owned Claude Enterprise plugin to a chosen version. What happens to a version an administrator then saves in claude.ai depends on the pin's origin and on the newest version before the save. A waiting version is one stored pending its content scan.

| Pin last set | Prior newest version | Saved version |
| --- | --- | --- |
| Through the Plugins API | Any | Stored, unserved until chosen |
| In claude.ai | Served or waiting version | Might be served without being chosen; `served_version_pinned` stays `true` |
| In claude.ai | Another version | Stored, unserved until chosen |